**Five mistaken beliefs about the Claude SDK tool runner**

The tool runner is a beta SDK helper that executes an application's tools when Claude calls them. Each belief below is wrong.

**"It only exists for Python and TypeScript on the Claude API."** The C#, Go, Java, PHP and Ruby SDKs have it too. Beyond the Claude API, it is offered on Amazon Bedrock (including bedrock-runtime), Claude Platform on AWS, Claude Models on Google Cloud (both Anthropic managed and Google managed) and Microsoft Foundry. All of these are beta.

**"A tool can only answer with text."** Results can be multimodal, because a tool may return content blocks of type text, image or document. The SDK's tool signature decides whether a tool gives back a string or content blocks, so check the language you are using.

**"Input is always validated before my code sees it."** TypeScript's `betaTool()`, imported from `@anthropic-ai/sdk/helpers/beta/json-schema`, is an exception. It defines a tool from JSON Schema without Zod, and Claude's generated input is not checked at runtime. Put the needed validation in the `run` function.

**"One Python decorator covers every case."** `@beta_tool` goes on an ordinary `def` function. With the async client, swap it for `@beta_async_tool` and declare the function with `async def`.

**"Every SDK infers the schema from my function."** Python's decorator does, but C# asks for it explicitly. A C# tool is a `BetaRunnableTool` with a `Definition` that contains the JSON schema and a `Run` delegate that executes when Claude calls the tool.